A marathon-training planner on Claude Opus 5.5 needs deep deliberation for sixteen-week schedules and much less for daily tips. Its developer tries a token cap on reasoning for one and an off switch for the other, and gets the same refusal both times:

```
"thinking.type.disabled" is not supported for this model
```

On Claude Opus 5.5, Claude Opus 5.6 and Claude Sonnet 5.6, the Claude API answers `thinking: {type: "disabled"}` or `budget_tokens` with that 400. These models control thinking depth through `output_config.effort`, whose default is `medium`. The developer omits `thinking` and sets effort per kind of request, for example on the long schedules:

```json
{
  "model": "claude-opus-5-5",
  "max_tokens": 4096,
  "output_config": {"effort": "high"},
  "messages": [{"role": "user", "content": "Plan sixteen weeks of marathon training."}]
}
```

A request that sets no effort runs at `medium`.